"Start chat" is a button at the top of a doc made with Claude Docs. A person invited to the doc by email (beta) clicks it to ask Claude to work on the doc with them, and the label changes to "Chat" once a chat has been started. Claude can do some of what that person's access allows. Whatever Claude reads becomes part of a chat in the invited person's account.